`claude-sonnet-5-6` and `claude-sonnet-5-5` each have a short list of permitted targets in the array form of server-side refusal fallbacks, the beta (`server-side-fallback-2026-07-01`) in which a request names the models that may re-serve it after a refusal. A `claude-sonnet-5-6` request may name only `claude-sonnet-5-5` and `claude-sonnet-5`. A `claude-sonnet-5-5` request may name only `claude-sonnet-5`, as in this Anthropic C# SDK line:

```csharp
Fallbacks = new([new("claude-sonnet-5")]),
```

The array form is documented only for the Claude API and Claude Models on Google Cloud (Anthropic managed).